**I'm new to calling Claude from .NET. How do I tell the client to give up after a time I choose? Is it a number of milliseconds somewhere?**

In the Anthropic C# SDK, the setting is the `Timeout` option, and it takes a `TimeSpan` rather than a raw number. Set it on the client to cover that client's requests:

```csharp
using System;
using Anthropic;

AnthropicClient client = new() { Timeout = TimeSpan.FromSeconds(42) };
```

If only one Claude API call needs a different limit, use `WithOptions`, which leaves the original client unchanged:

```csharp
var message = await client
    .WithOptions(options =>
        options with { Timeout = TimeSpan.FromSeconds(42) }
    )
    .Messages.Create(parameters);
```

Both examples set 42 seconds. The variable `parameters` holds the `MessageCreateParams` for your request.